**Does every Claude deployment take `role: "system"` messages in the middle of a conversation? I have a fallback model configured and I'm unsure about it.**

Not every one. Mid-conversation system messages are accepted only on certain platforms and by certain Claude models. On the platforms that accept them, every model with preserved thinking is included, so those models are covered once you have confirmed the platform.

Your fallback deserves its own check against the availability list for mid-conversation system messages, since switching can land you on a model that isn't on it. For a model that takes no system messages, deliver a reminder as a text block in the user message.